**approval_required vs. grant_required when attaching a bucket**

*My External Storage attach request came back with `approval_required`. Is that just another name for `grant_required`?*

They concern different approvals. In Enterprise Frontier Safeguards (in beta), the Admin API request that attaches customer-owned storage to a workspace can return either one. `grant_required` means Anthropic's approval for customer-owned storage doesn't cover that workspace. `approval_required` relates to Anthropic's approval to turn off Anthropic Human Review. The process for getting that approval is described in the guide "Set up Enterprise Frontier Safeguards on Claude Platform", so go there when you see `approval_required`.